# Reading a request span from the Claude SDK: name, kind and status

In OpenTelemetry, a span is one timed step, and a trace is the tree of spans that share a trace ID. The anthropic SDK emits one span for each request it sends. The feature is in beta, and names and attributes can change between versions.

**Name.** The span name is derived from the API method. Start with `anthropic.`, append the method path with its dots, and drop `beta`. In Python, `client.messages.create()` yields `anthropic.messages.create`, while the Managed Agents call `client.beta.sessions.events.send()` yields `anthropic.sessions.events.send`.

**Kind.** A request span has kind `CLIENT`, since it records an outbound request as the SDK sees it. The Claude API produces its own span for that request with an identical name and kind `SERVER`. In your backend the `SERVER` span appears directly beneath the `CLIENT` span. These server-side spans exist for the Claude API only, and they reach you through a destination (your backend's OTLP HTTPS endpoint and auth header) registered in the Console.

**Status.** `OK` means the call returned, and `ERROR` means it raised. The attribute `error.type` gives the cause in one of three forms:

- an API error type, such as `rate_limit_error` or `overloaded_error`
- an HTTP status, such as `502`
- `connection_error` or `client_timeout_error`, for transport failures

**Extent.** A single span covers the whole call, retries included. The attribute `http.request.resend_count` appears when the SDK retried.

A successful request to `claude-sonnet-5-5` printed this heading line, showing name, kind, status and duration:

```
anthropic.messages.create  [CLIENT  OK  0.69s]
```